Claude comes with enterprise security and full audit trails, according to Anthropic's Claude for sales page. The same page states that Claude does not train on a customer's data by default on Team and Enterprise plans. That statement has two conditions: it describes the default setting, and it names those two plans. Anthropic presents these points under "Security and controls revenue leaders expect."